A speechwriting app shows each customer a running size estimate for long keynote drafts. When Claude Sonnet 5.6 stops partway through a draft, the developer falls back to counting characters, afraid that a real measurement would spend the pass needed to continue.

That workaround is unnecessary on the Claude API. With Resumable Messages (beta header `resumption-2026-10-08`), a paused turn is continued with a resumption token, and the token counting endpoint accepts the `resumption` parameter:

```json
"resumption": { "type": "enabled", "token": "Er0BCkYIBxgC..." }
```

The number that comes back includes the incomplete block, meaning the piece of output that was unfinished when the turn paused. Counting doesn't consume the token, so the app can measure first and then send the same token in the real resuming request. The SDK's automatic resuming doesn't apply to token counting.